**Q: In Token Weather, "Storm" is the top level, meaning 90% or more of the context is gone. Right?**

No. In the Token Weather mod for Claude Code, Storm is the second-highest of five forecasts, and it covers 75–89% of the context window. The top level, from 90% up, is "Compact soon". The full scale is:

| Used | Forecast |
|---|---|
| under 25% | ☀ Clear |
| 25–49% | ☁ Cloudy |
| 50–74% | ☂ Showers |
| 75–89% | ☇ Storm |
| 90% up | ↯ Compact soon |

A session at 81% therefore reads ☇ Storm, while one at 67% reads ☂ Showers and one at 18% reads ☀ Clear.